**Q: My team uses Claude on Google Cloud, the Anthropic-managed setup. What URL lists our files, and how do I authenticate?**

On Google Cloud (Anthropic managed), List Files from the beta Files API is reached through `claude.googleapis.com`. The URL names your project, the `global` location and your workspace, then ends in `invoke/v1/files`. Authentication is a bearer token printed by `gcloud` from your application default credentials:

```bash
curl https://claude.googleapis.com/v1/projects/$ANTHROPIC_GOOGLE_CLOUD_PROJECT/locations/global/workspaces/$ANTHROPIC_GOOGLE_CLOUD_WORKSPACE_ID/invoke/v1/files \
    -H 'anthropic-version: 2026-10-21' \
    -H "Authorization: Bearer $(gcloud auth application-default print-access-token)"
```

Set `ANTHROPIC_GOOGLE_CLOUD_PROJECT` and `ANTHROPIC_GOOGLE_CLOUD_WORKSPACE_ID` before running it. The workspace ID travels in the URL path here, so this request sends just two headers: `anthropic-version` and `Authorization`.